**Q: Claude in Chrome asks for alarms, notifications, offscreen, downloads. What for?**

Each of these required permissions supports one behavior of the Claude in Chrome browser extension:

- `alarms` lets Claude run scheduled tasks at specific times you choose, such as checking something on a website at a set time every day.
- `notifications` lets Claude send a notification on your computer when it finishes a task or needs you to take action.
- `offscreen` lets Claude play notification sounds in the background when your attention is needed.
- `downloads` lets Claude download files from websites and open them when you ask it to save or work with files as part of an automated workflow.

You need to grant all four to install and use the extension.